Two teams at a design agency have opposite complaints about Claude in Slack. The project managers want tidier reports, and the illustrators want shorter replies. Neither team has ever said so to Claude.

Claude Tag, which is Claude working in Slack, adapts to instructions but won't guess them. Each team should tell Claude how to behave in its channel and ask it to remember. For more structure, the project managers write:

```text
@Claude remember for this channel: always format reports as a table, and ask before posting anything longer than a screen.
```

For less noise, the illustrators write:

```text
@Claude remember for this channel: keep replies to three sentences unless someone asks for detail.
```

Either team can verify what stuck by asking Claude what it remembers about the channel.